Finding existing Spotify Ads API businesses and ad accounts, creating new ones, listing members, and inspecting or updating supported profile and billing fields are all administrative tasks. The Spotify Ads API plugin in the Claude marketplace, which manages Spotify advertising through natural language, groups these tasks in a single component. That component is named account-admin.